**Why a list result gets wrapped in an object**

A list of weather alerts could be described as a bare array, yet the `get_alerts` tool in the Ruby version of the Model Context Protocol (MCP) weather tutorial puts the array under a key named `alerts`. The wrapper keeps the tool usable with older clients. For any client on MCP protocol version 2025-11-25 or earlier, the top level of an output schema has to be an object. With the Ruby MCP SDK, the outer shape of the declaration looks like this:

```ruby
output_schema(
  properties: {
    alerts: { type: "array", description: "Active alerts, empty if there are none" }
  },
  required: ["alerts"]
)
```